An orchestra's librarian keeps program notes in a Word document and wants Claude to revise it for the new season. So far the developer's tool extracts the text and pastes it into the prompt.

Agent Skills can work on the file itself. Skills are folders of instructions and scripts that run through the code execution tool in the Claude Messages API, and Anthropic's `docx` Skill covers Word documents. Giving a Skill an existing file takes two steps. First, upload the file through the Files API. Second, reference it in the Messages API request with a container upload block.

That request also lists the Skill in `container`, as `{"type": "anthropic", "skill_id": "docx", "version": "latest"}`, and includes the `code_execution_20250825` tool. A document the Skill creates is identified by a `file_id` in the code-execution tool result blocks and must be downloaded with the Files API.